Twelve bird descriptions kept tripping up a Claude-powered birdwatching identifier, so its maker added prompt guidance aimed at those failures. All twelve now pass, yet the score on the descriptions nobody studied has not budged.

In eval hill-climbing, the round-by-round process of improving a Claude app against a fixed eval, this pattern is overfitting. The twelve belong to the train split, the cases the analyzer reads when looking for failures. The unstudied ones form the test split. A gain on train that does not appear on test means the change was fitted to the particular cases the analyzer read.

The maker should revert the added guidance and, in the next round, attack the problem from a different angle. The number that counts at the end of the climb is the test-set change versus the starting point, so the twelve new passes are not a result.